**One-line helper to pull text out of a Claude response in PHP**

*I want a tiny utility for the Anthropic PHP SDK: `fn($message) => $message->content[0]->text`. Any reason not to ship it? We use Claude Opus 5.6.*

Don't ship it. The `content` array holds blocks of different types, and reading `->text` on element zero throws whenever that element is something other than a `TextBlock`. Extended thinking is the typical trigger, because a `ThinkingBlock` (the model's reasoning) then comes ahead of the answer text. Thinking is always on for Claude Opus 5.6, so your helper is exposed to exactly this case. Walk the array and check each block's type first:

```php
foreach ($message->content as $block) {
    if ($block->type === 'text') {
        echo $block->text;
    }
}
```

The `$block->type === 'text'` test keeps `->text` from being read on any other kind of block.